**Q: Beta files in the Anthropic TypeScript SDK. Upload, list, remove: which methods, and what comes back?**

All three are on `client.beta.files`.

Uploading is done with `upload` (the method is not named `create`). It sends POST /v1/files and returns `BetaFileMetadata`. Listing is done with `list`, which sends GET /v1/files and returns `BetaFileMetadataPageCursor`. Removal is done with `delete`, which takes the file's ID, sends DELETE /v1/files/{file_id} and returns `BetaDeletedFile`.

The SDK also has a non-beta `client.files` with methods of the same names on the same paths. Its types have no `Beta` prefix: `FileMetadata`, `FileMetadataPageCursor` and `DeletedFile`.

```ts
client.beta.files.upload({ ...params });
client.beta.files.list({ ...params });
client.beta.files.delete(fileID, { ...params });
```